Faster agent runs need not mean skipped tests. Claude Opus 5.6 can be told to break a test suite into pieces that don't depend on each other, launch them together in a single tool call, and hold its checking or measuring scripts to around a minute unless reliability demands more. All usual tests and checks, slow ones included, keep their normal frequency. These instructions make up the slow-command reminder, a system message whose first words are "One of your commands was slow. From now on, make slow commands finish sooner."